**Q: How do I limit reasoning depth for an agent in Claude Managed Agents?**

*In my chat backend I send `thinking={"type": "enabled", "budget_tokens": 10000}` to control how much Claude reasons before answering. What's the agent version of that?*

Set effort on the agent's model. Effort is the setting that controls thinking depth and cost, and it is what Managed Agents gives you in place of a token budget.

The parameter in your backend is extended thinking, a deprecated feature in which you choose the thinking budget yourself on each request. Choosing that budget is possible only on the Messages API, so Managed Agents offers no developer-set `budget_tokens`. The service picks the thinking mode itself: manual thinking with a fixed, unchangeable budget on Claude 4.5 models, and adaptive thinking on newer models.